**Two gaps in server-side fallback coverage**

Server-side fallback on the Claude API retries refused requests on another model, with two gaps tied to the refusal category. Certain categories are excluded outright, and it never retries those. Separately, when server-side fallback is set to `"default"`, some categories have no recommended model to route to. In both situations the application receives a refusal even though fallback is configured. A retry in the developer's own code is an option only where the category allows it.